A shared client that always attaches a sampling setting will break on many Claude models. Claude Haiku 5.5 tolerates default `temperature` and `top_p` values but never `top_k`, and that tolerance ends on API version `2026-10-21`, where any value of the three is a 400. Claude Sonnet 5.6 can take a default value only on versions before `2026-10-21`. Opus 4.7, Opus 4.8, Fable 5/5.1/5.2, Claude Opus 5, Claude Opus 5.5 and Claude Opus 5.6 return a 400 for any of them. For these models, strip `temperature`, `top_p` and `top_k` from the request body.